Rewriting a prompt or swapping a model might look like an easy way to speed up a Claude API application, yet some of those pieces are not the optimizer's to touch. A prompt may have an owner, and a model choice may be locked by a contract. By default such parts are left alone, and they are mentioned when the first change is proposed. The rule covers anything that looks owned or pinned.